# Troubleshooting: finding and naming a third-party plugin in Claude Code

## Claude Code can't find a well-known plugin

**Symptom.** Running `/plugin install <name>` in a Claude Code session returns `Plugin "<name>" not found in any marketplace`.

**Possible cause.** That command looks the name up in your marketplaces, which are the plugin catalogs Claude Code has added. A plugin can be popular and still be missing from every Anthropic marketplace, since many authors distribute plugins through their own third-party marketplaces.

**Fix.** Add the author's repository, and then install from it:

```
/plugin marketplace add <owner>/<repo>
/plugin install <plugin>@<marketplace-name>
```

Because Anthropic performs no review of third-party marketplaces, go through the "Plugin security and trust" guidance for Claude Code before running the first command.

## It's unclear what to type after `@`

**Symptom.** The repository has been added, and you are about to reuse `<owner>/<repo>` in the install command.

**Cause.** The two commands take different identifiers. `/plugin marketplace add` expects the repository in `<owner>/<repo>` form. `/plugin install` expects the marketplace name, which is defined by the `name` field of that marketplace's `marketplace.json`.

**Fix.** Get the name from either of two places:

* Look at the output of `/plugin marketplace add`. Claude Code displays the marketplace's name once the add is done.
* Open `.claude-plugin/marketplace.json` in the repository and read the `name` field.

Put that value after `@` when you install.